**DOCX Processing Skill: two task headings**

DOCX Processing, an example Agent Skill from Anthropic, organizes its main file, `SKILL.md`, around what the user wants to do:

```markdown
# DOCX Processing

## Creating documents

Use docx-js for new documents. See [DOCX-JS.md](DOCX-JS.md).

## Editing documents

For simple edits, modify the XML directly.

**For tracked changes**: See [REDLINING.md](REDLINING.md)
**For OOXML details**: See [OOXML.md](OOXML.md)
```

Under "Creating documents", the tool is docx-js and the detail is in `DOCX-JS.md`. Under "Editing documents", simple edits mean changing the XML directly, and advanced editing needs are covered by separate linked files.